**What kind of project actually calls for Claude Fable 5.2?**

Anthropic positions Claude Fable 5.2 for the most ambitious, open-ended technical work, in fields like coding, finance, and the sciences. In its November 12, 2026 article on choosing a model for knowledge work, it described Fable 5.2 as best for the most demanding reasoning and long-running work. The examples given were deep multi-step research and coding that can be handed off to a large team of subagents running for hours. For most knowledge work, though, Anthropic's advice is to start with Claude Opus 5.5 and move to Fable 5.2 when a project's scope and complexity call for it.